`"ask"`, as the top-level `evaluated_permission` on a Claude Managed Agents tool-use event, means the call is paused for your approval. The `evaluation` object on the same event names the cause in one of two forms:

```json
{"type": "always_ask"}
{"type": "auto", "evaluated_permission": {"type": "ask", "reason_code": "indeterminate"}}
```

With the first, the resolved permission policy is `always_ask`. With the second, the policy is `auto`, under which the server evaluates each call, and the server reached no determination on this one. You answer the pause with a `user.tool_confirmation` event.